It is Aiko's first week as a marketing assistant at a language school. Her manager has added an advertising add-on to Claude, and Aiko doesn't yet know what it can run, how to pick the school's account, or how files fit in.

The add-on is Facebook Ads by Markifact, a plugin in the Claude marketplace, and it includes a component named getting-started for people in her position. That component teaches how to use the Markifact plugin to discover and run marketing operations, select connections and accounts, and work with files. Those topics line up with Aiko's three questions. Its description says to use it "for onboarding or guidance on the plugin's workflow," so it suits her first week and any later moment when she needs guidance on how the plugin's workflow goes.